**Q: I have a big Grasp table. How do I cut it down to a top ten in Claude?**

The Grasp plugin from the Claude marketplace has a skill named `screening-and-shortlisting` for this. It screens and shortlists Grasp tables or universes, meaning long source lists, into qualified, prioritized, ranked or top-N outputs. A top ten is a top-N output with N set to ten. The skill works across companies, buyers, targets, peers, competitors, acquirers, investors or deals, so it applies whether the rows in your table are potential buyers, peer companies or transactions. Building or importing the long list in the first place is described under another skill in the same plugin, `creating-tables`.